Two situations make the Claude API reject a conclusion sent for an already closed compliance review case (a record of messages that Anthropic flagged and sent to an organization). In one, the case holds a response that differs from the new request, such as `no_violation` on record and `violation` now being sent. In the other, the closed case holds no response. Both produce a 400 from the beta Respond to Review Case endpoint, with `case_closed` in `error.details.error_code`.